# A build pipeline with no stored secret

Ingrid maintains the release pipeline for a weather app. One step calls Claude, and she is tired of pasting a key into the pipeline's settings. She wants the job to prove who it is some other way.

Workload identity federation on Claude Platform does this. It lets a CI pipeline authenticate as a service account, a non-human member of the Claude Console organization, without storing a secret. The setup has two parts. First, Ingrid registers her CI provider as a federation issuer. Second, she adds a rule that maps the provider's OIDC tokens to the service account.

For configuration through the Admin API, credentials matter: an Admin API key (`sk-ant-admin01-...`) covers neither service accounts nor workload identity federation. An organization admin gets an OAuth token with the `org:admin` scope by running `ant auth login --profile admin --scope org:admin`.